**`tools_changed`, but I send the same tools every time. What gives?**

*Same five tools on every Claude API call, nothing added or dropped, and cache diagnostics still flags them.*

Matching membership is only part of it. Cache diagnostics returns `tools_changed` whenever the `tools` array differs from the previous request. Adding or removing a tool triggers it, and so do two subtler things: reordering the tools between turns, and serializing a tool's `input_schema` JSON non-deterministically.

Since your set is stable, check those last two. Send the same tool list on every turn in a fixed order, and serialize each schema deterministically, for example by sorting its keys, so the same schema always comes out the same way.